`ant apply` is the provisioning command of the copilot-kit-ag-ui finance assistant quickstart in anthropics/claude-quickstarts:

```sh
ant apply --yes agents environments
```

It reads the `environments/` and `agents/` directories, creates the cloud environment and the agent from them, and writes the resulting IDs to `claude-lock.json`. Running it again changes nothing until one of the files has changed.